**Q: I heard Claude Opus 5.5 is faster than Opus 5. My understanding is that speed saves me time but doesn't cut my token count. Do I have that right?**

You do. Anthropic said Claude Opus 5.5 generates output more than 30% faster than Claude Opus 5. The faster output does not increase the cache hit rate, which is the share of input read from cache, and it does not use fewer tokens. What it gives you is less waiting on long runs. Anthropic pointed to this as especially relevant as Claude works longer unattended or uninterrupted.